Unattended runs need two safeguards against stalled approvals in Claude Managed Agents. A scheduled session has no one on its event stream, and a tool call marked `evaluated_permission: ask` waits indefinitely for a reply. The first safeguard is a webhook handler that lists the session's events and sends `user.tool_confirmation` for each paused call, with denial as the answer unless the user gave a rule. The second is a timer that checks the events of `running` sessions and replies once per call, because async tools might prevent the webhook from coming. The webhook is `session.status_idled`, and the user registers its URL in Console.